A small business owner may have a Shopify store connected to Claude, an accounting ledger, both, or neither, and the business report Claude builds is meant to work from whatever is actually available. When something is missing, the report degrades gracefully. Shopify and the ledger were described as "two more legs into the same pulse" in the "More sources" reference for business-pulse, a skill in Anthropic's Small Business plugin, published in the anthropics/knowledge-work-plugins GitHub repository.